**Q: What does Anthropic say agents can do that current automation can't?**

Anthropic's guide "Building Effective AI Agents: Architecture Patterns and Implementation Frameworks" names three kinds of work: open-ended problem-solving, dynamic decision-making, and complex multistep processes where the path forward isn't predetermined, meaning that the steps are not fixed in advance. In the guide's words, agents "offer the potential for scaling operations in ways current automation could never deliver". Anthropic presents this as a potential, and it makes the claim for companies across industries, without limiting it to one sector.